**Turning on a server tool such as web search mid-run**

Server tools are run by the API, so the Anthropic TypeScript SDK's beta tool runner only has to forward their definition. Passing a raw definition does that: it goes out unmodified, the runner doesn't execute it, and a same-named tool the runner was executing is no longer run. Doing this with a client tool yields a "not found" error result on each call, just as a raw client tool in `tools` does. The method is `BetaToolRunner.addTools()`, under the `inline-tools-2026-09-15` beta.

```ts
runner.addTools({
  type: 'web_search_20250305',
  name: 'web_search',
});
```